Building a renewal calendar is one of the tasks Claude can take on after it is connected to Ivo, where a user's contracts are kept in contract rooms. The Ivo plugin in the Claude marketplace handles this task with a dedicated skill, and that skill is called renewal-calendar. Its listing names renewal calendars among the plugin's main uses.